**My Go function ran and produced an answer. How do I package it for Claude, and how does it get matched to the right call?**

Use `anthropic.NewToolResultBlock(toolUseID, content, isError)` from the Anthropic Go SDK. It builds a `tool_result` block, the content block that returns a tool's output to the Claude Messages API, and gives it to you as a `ContentBlockParamUnion`. The first argument is the `tool_use_id`, which you take from `block.ID` on the tool call you are answering:

```go
result := fmt.Sprintf("%d", in.A+in.B)
toolResults = append(toolResults,
    anthropic.NewToolResultBlock(block.ID, result, false))
```

Here `in` is the parsed tool input and `toolResults` is a `[]anthropic.ContentBlockParamUnion`. The last argument is the error flag, `false` for this successful call. Send the collected blocks back in a user message.